Most tokens at the executor's rates, and results near those of the advisor working alone: that was the trade offered to long-horizon agentic workloads on the Claude API on April 9, 2026. "Executor" here means the faster of two paired models, which generated the bulk of the tokens. "Advisor" means the higher-intelligence model, which contributed strategic guidance mid-generation. Developers got this arrangement by using the advisor tool, then in beta behind the header `advisor-tool-2026-03-01`.